Volunteers deploy a food-bank shift-reminder writer on donated machines, and each machine has different leftovers from earlier setups. The code creates its Claude API client without passing a credential, so the maintainer wants to predict which one gets picked.

The Python `anthropic` v2 and TypeScript `@anthropic-ai/sdk` v1 clients (API version `2026-10-21`) go down this list and use only the first item found:

1. `ANTHROPIC_API_KEY`
2. `ANTHROPIC_AUTH_TOKEN`
3. The profile that `ANTHROPIC_PROFILE` names
4. The workload identity federation variables
5. The active profile on disk

A machine with both of the first two variables set authenticates with the API key, and the client logs a warning once. To make such a machine use the token, the maintainer unsets `ANTHROPIC_API_KEY` or passes the token in code.